Aiko, a research assistant at a polling firm, sent survey comments to Claude as one bulk job and saved the job's ID. She keeps calling the method that looks the job up and can't work out where to fetch the output for her spreadsheet.

The job is a message batch, and the Anthropic TypeScript SDK has a dedicated method for its results: `client.messages.batches.results`. It takes the batch ID first and a parameters object second, and it sends GET /v1/messages/batches/{message_batch_id}/results. Its return type is `MessageBatchIndividualResponse`. The method Aiko had been using, `retrieve`, calls the same path without the `/results` suffix and returns the `MessageBatch` object.

```ts
client.messages.batches.results(messageBatchID, { ...params })
// GET /v1/messages/batches/{message_batch_id}/results
// -> MessageBatchIndividualResponse
```